An admin's Always allow setting ends the Team and Enterprise limit on a Microsoft 365 connector tool in Claude only when two conditions hold. If the organization has more than one Microsoft 365 connector, the setting must be saved on each of them. It must also be saved on or after November 9, 2026; one saved before that date doesn't end the limit until an admin saves it again. The limit covers 11 email-sending, calendar, automatic-reply, and Teams messaging tools, and in HIPAA-enabled organizations the setting doesn't end it.